**Serving both the join and the person searching**

Joining records calls for a normalized identifier, while someone at a plant recognizes and searches for the value exactly as their own system shows it. Claude for Manufacturing meets both needs by forbidding a contract field from holding just one version: each field containing one of the six join keys includes the normalized key together with the verbatim value. The handoff contract rule is titled "Identifiers carry both forms", and the ladder for the keys is kept in `skills/data-consolidate/reference/join-keys.md`.